To work through Instagram conversations and comments that still need an answer, a Claude user can have them listed and have replies drafted, provided the Instagram connector is signed in. No draft goes out unless the user approves it. This reading, triaging and answering of direct messages and comments is handled by `inbox`, a component of the Instagram plugin for Claude.